Because a sweep across models and settings can be trusted only as far as the eval beneath it, according to the workshop README, checking the eval gets a phase of its own. That audit is Phase 1, a take-home for attendees to apply to their own suites once the conference is over, while the live session is spent on Phase 2, the sweep. This two-phase structure belongs to Anthropic's Code with Claude workshop "Picking the Right Model".